Before writing any server code, a developer at a campground reservation site sketches what should go into and come out of the service behind its Claude support chatbot, and which extras to budget time for.

A simple contract works: the HTTP service could accept the user input, such as a camper's question about hookups, and return the Assistant response in its entirety. The service could also have three characteristics:

- Server-Sent Events (SSE), which allow real-time streaming of responses from the server to the client.
- Caching, which can improve response times and reduce unnecessary API calls.
- Context retention, which maintains context when a user navigates away and returns.

Flask or FastAPI are example frameworks for wrapping the chatbot's Python code into such a service.